# Questions and Answers on Wording in the skill-creator Guide

**Where is the guide, and how does its process begin?**
It is the file `skill-creator-original.md`, a reference in the skill-development skill of the plugin-dev plugin in anthropics/claude-plugins-official. It teaches how to create skills, the packages that extend Claude with specialized knowledge and workflows. The first four steps are understanding the skill with concrete examples, planning the reusable skill contents, initializing the skill, and editing the skill.

**What does the guide suggest asking a user in Step 1?**
Its illustration is an image-editor skill. The sample questions ask what functionality the skill should support, request examples of use, and ask what a user would say that should trigger it. One question proposes imagined requests, 'Remove the red-eye from this image' and 'Rotate this image', and then asks whether the user imagines other uses.

**How many questions belong in one message?**
The guide gives no number. It says to avoid asking too many in a single message so that users are not overwhelmed, to lead with the most important ones, and to follow up as needed.

**When does the questioning end?**
Step 1 concludes once there is a clear sense of the functionality that the skill should support.

**How should the skill's own text be phrased in Step 4?**
The whole skill uses imperative/infinitive form, with verb-first instructions and no second person. "To accomplish X, do Y" is preferred over "You should do X" and "If you need to do X", because objective, instructional language maintains consistency and clarity for AI consumption.